A team adopting Anthropic's oncall-kit keeps the incident process it already has, because Claude is instructed never to invent a new one during setup. Records might live in tickets, in pager incident objects, in per-incident channels provisioned by incident tooling, or in threads in the on-call channel, the default that needs no infrastructure. Whichever way the team declares incidents today is what gets bound. The `oncall-setup` skill records that choice in the capability slot named `incidents`.